`claude-api`, the open-source Agent Skill that ships with Claude Code, accepts two styles of request. One is plain language:

```text
Build a streaming chat UI with the Claude API in TypeScript
```

The other is a subcommand:

```text
/claude-api migrate this code base to the latest Claude Opus model and re-tune effort
```

`/claude-api managed-agents-onboard`, for setting up an agent on Claude Managed Agents (beta), is another subcommand. In every case the skill loads the documentation for the relevant language and guides Claude through the implementation using current API patterns and best practices.